A welder ran well for most of the day and then broke down at 02:20, and it is still stopped. The maintenance manager worries that its good average will make it look healthy on the morning map. The floor view in Claude for Manufacturing's daily-production-report skill handles this with a fixed rule: a machine that is currently down is always shown as poor, whatever its day's OEE. The floor view is the plant schematic whose machines are normally coloured by OEE thresholds, but those thresholds never recolour a down machine. The welder is printed with its start time, "down since 02:20", and never as "down 0 min", because an ongoing outage has a null duration, not a zero one. The rule exists so that a down machine is not coloured green because the day's average was fine.